**I'd love for Claude Code to run my own stuff automatically, say whenever a session begins. Is there a feature for that?**

Use the `hooks` setting. A hook is an action of yours that Claude Code runs at a point in its lifecycle, for example at session start or just before a tool call. The action can be a command, a prompt, an agent, an HTTP request, or an MCP tool.

You can define `hooks` in user (`~/.claude/settings.json`), project (`.claude/settings.json`), local (`.claude/settings.local.json`), or managed settings. Hooks from those four scopes are merged together, so a project's hooks don't replace yours. With the key unset, which is the default, no hooks run.